**Netlify Enterprise on the Claude Marketplace**

Netlify Enterprise appears on the Claude Marketplace in the deployment platform category and carries the label "Powered by Claude". A deployment platform is the place where finished code is published and run so that people can use it. The listing calls Netlify "a unified, secure platform to build and deploy apps."

The listing divides the work into two parts. A team first builds what it needs with Claude, and it then deploys the result to Netlify. The projects it has in mind range from internal team tools to customer apps. Netlify is presented as a flexible platform that the organization can oversee, with what teams need to build, iterate on and deploy apps, so that a project can move from prototype to production in one place.

The link between the two parts is direct deployment. According to the listing, teams can ship three kinds of things: apps, sites and agents. These can come straight from either of two starting points, Claude Code or Claude artifacts, and their destination is a global edge network, meaning servers spread across many locations. The listing also promises preview URLs on every change. A preview URL is a web address at which a changed version can be viewed, which fits the listing's description of Netlify as a place to iterate on apps as well as to deploy them.